**Why do I have to paste the oncall-kit routines myself, and how do I change one later?**

The `oncall-setup` skill in Anthropic's oncall-kit gives that step to the human on purpose. Routines belong to the Slack channel and its members, and Claude is told not to install standing work for a team without them seeing exactly what it says. At the final gate of Phase 4 (Install), Claude confirms each routine you installed by listing the channel's standing work back. It then reminds the team of two routes for changes. To change when or where a routine runs, edit the routine in the channel. To change how it works or its policy, open a PR against the repo.